**Is it 733 tokens or 881?**

A turn of an inventory agent, in one run on Claude Opus 5.5, reported 733 output tokens and 148 thinking tokens. The turn's output was 733, since the 148 sit within that figure. Likewise, the preceding turn produced 595 in all, of which 99 were thinking. When the agent sends its history with subsequent Claude API requests, that thinking comes back in as input. So `thinking_tokens` describes a share of `output_tokens` and is never an amount to add to it.